# What to Log From a Managed Agents Session in Rust

A useful log of a Claude Managed Agents run shows what the agent said, which paused tools came up for approval, what went wrong and why the run ended. This guide covers those four records for the Rust SDK's beta session stream. `Event` stands for `BetaManagedAgentsStreamSessionEvents` and `Block` for `BetaManagedAgentsAgentMessageContentBlock`.

**Agent output.** An `AgentMessage` has no single string to print. Iterate over its `content` list and take `text` from each `Text` variant.

```rust
Event::AgentMessage(message) => {
    for block in message.content {
        if let Block::Text(block) = block {
            println!("agent: {}", block.text);
        }
    }
}
```

**Paused MCP calls.** In the arm for an `AgentMcpToolUse` event with a permission of `Ask`, build one name from the server and the tool with `format!("{}/{}", call.mcp_server_name, call.name)`. That name goes to your approval check along with `call.input`, and the same string works well in a log line.

**Errors.** Record a `SessionError` and continue. Leaving the loop here is a mistake, since a session that gives up follows with an idle or terminated event.

```rust
Event::SessionError(event) => eprintln!("Session error: {:?}", event.error),
```

**The ending.** `SessionStatusIdle` has two distinct fields. `stop_reason` is read with `kind()`. `stop_details` is optional, and its `kind()` tells why the session stopped early, such as a refusal. Write out `stop_details` ahead of the `break`.

```rust
Event::SessionStatusIdle(idle) => {
    if let Some(details) = &idle.stop_details {
        eprintln!("Stopped early: {}", details.kind());
    }
    if idle.stop_reason.kind() != "requires_action" {
        println!("Stopped: {}", idle.stop_reason.kind());
        break;
    }
}
```